An IP specialist hears about a colleague's new battery design in the hallway. Nothing has been written up, and she has little more than a working name for it.

She can still start the `invention-intake` skill in Anthropic's ip-legal plugin (anthropics/claude-for-legal). The command accepts a pasted or described invention disclosure, just a title, or no argument at all:

```
/ip-legal:invention-intake
```

When no disclosure is supplied, the skill asks seven intake questions in one batch and then waits. They cover what the invention is, the problem it solves, how it differs from what existed, the inventors, public disclosure, status, and technology area.

With details in hand, she could pass a description directly, as in the skill's own example:

```
/ip-legal:invention-intake "a new cache-eviction algorithm that uses a learned model rather than LRU; conceived Q1 this year, not yet disclosed, engineering prototype in internal staging"
```